**We search training videos and keep a thumbnail plus a transcript per clip. What fits inside Claude's `search_result` block?**

Only the transcript fits. A `search_result` block, the Claude API's wrapper for retrieved content that Claude can cite, holds text and nothing else. Images and other media are unsupported in its `content` array, which rules out both the thumbnail and the clip. Every array item has to be a text block whose `type` is `"text"` and whose `text` is a non-empty string:

```json
"content": [
  {"type": "text", "text": "Transcript of the onboarding clip."}
]
```

A clip whose transcript comes back as `""` has no valid text block to contribute, so check for empty strings before you build the array.